**Q: Can Cowork admins pull plugins from a private GitHub repo? I heard that's possible but still in beta.**

You heard correctly. Anthropic's February 24, 2026 Cowork update listed private GitHub repositories as plugin sources, and that option was in private beta at the time. It was one of four ways admins gained more control over which plugins their teams can access. The other three were org-specific marketplaces, per-user provisioning, and auto-install. The same update overhauled connectors, which link Claude to the tools a team already uses. That overhaul brought an improved directory, streamlined admin controls, and easier management of which connectors are bundled into plugins.